Each edition written by the daily-brief agent from anthropics/claude-quickstarts is meant to carry a title of the form "Daily brief, <weekday> <month> <day>". The agent, which runs on Claude Managed Agents as a scheduled deployment, gets that template at the start of every run, together with the instructions "Write today's brief." and "Follow your run steps in order." All three come from the run's first message, which is the body below the frontmatter in `agents/daily-brief/deployment.md`.